**What Claude can see in Microsoft 365, and when it looks**

A SharePoint file or mailbox that a member can't view in Microsoft 365 stays out of reach when that member asks Claude for it. Two things prompt Claude to access Microsoft 365 data: a request from the user, and a scheduled task the user created that requires it. The first safeguard, in which Claude's view matches each person's existing rights, is the Microsoft 365 connector's permission inheritance.